Fast mode on the Claude API should be judged with its cost set beside its gain, since it is a paid way of cutting latency. When asked "is fast mode worth it for us?", `/claude-api latency-optimize` says whether it is likely worth measuring for that code, and names an alternative that adds no cost and moves the same term of the wait: fewer output tokens. "Adds no cost" refers to dollars only, so trimming output still needs an eval to show that answer quality held.